**Q: A colleague told me the C# SDK has no support for Claude Managed Agents on Amazon Bedrock. Is that right?**

Your colleague's information is out of date. Support for Claude Managed Agents on Amazon Bedrock was added to the Anthropic C# SDK in version 13.16.0, which was released on 2026-12-01. If your project references 13.15.0 or an older `Anthropic` package, upgrade to 13.16.0 or later to get it.

The only other feature in that release was a new error code, `storage_not_ready`. Add it to your error handling if you match on specific codes.